**Type erasure spares fields, not local variables**

Type erasure in Java applies to generic types outside of class fields, and that affects the Claude Java SDK when it derives a JSON schema for structured outputs. A local variable typed `List<Book>` can't produce a valid schema. The field `BookList.books` can, since Java keeps generic type information for fields in the class's metadata.

```java
static class Book {
    public String title;
}

static class BookList {
    public List<Book> books;
}
```